**Why ask the agent for one-sentence status notes?**

Keeping each status note to one short sentence is the prompt change to make when users watch an agent's running commentary on Claude Managed Agents (beta). The reason is model-specific: with Claude Opus 5.5 and some other models, a longer passage written between tool calls might never be delivered as `agent.message`. Check for this before moving an agent to a new model. What shows up on the event stream in that case is a textless event named `agent.thinking`.